Priya is writing the glossary for her team's runbook on running Claude Code in their own network. She has one entry called "token" and keeps finding that colleagues use the word for different things, including the one that Anthropic's servers accept.

In a setup with the self-hosted Agent Proxy, that kind has a specific name. "Anthropic tokens" are the runner and session tokens that the Anthropic API accepts directly. A runner is the pod, VM, or container that takes a session, and a session is the Claude Code process that does the work.

The proxy keeps the Anthropic tokens for runners and sessions in memory. By default, the runner and its sessions hold a different kind, tokens that work only through an Agent Proxy for their environment, although some tokens also work without it. Priya splits her entry in two.